Three things move a Claude latency optimization away from its default measure: a concern about slow outliers, a deadline, or a specific target. With none of them mentioned, the `/claude-api latency-optimize` workflow sets no numeric goal and works on the wait of the middle request, the one with half of the requests faster and half slower. That measure is the typical wait, known as the median or p50.